**Q: I remember the egress allowlist only touching Code's preview pane when the built-in browser was turned on. Is that still true, and do the browser's allowed domains count for previews?**

That was the behavior before Claude Desktop 6.6395.0, when `allowedEgressHosts` applied to previewed pages only while the built-in browser was on. From that version, Claude Desktop on third-party (3P) applies the list to pages previewed in Code with the browser off as well, where sessions run on the device.

The browser's domains count under two conditions. The app must be Claude Desktop 20.12914.0 or later, and the built-in browser must be on with the `block` policy. Previewed pages can then also load from the sites in `builtinBrowserAllowedDomains`.